A public library's reading advisor checks the catalog with a tool and chats over many turns. Its developer is building an invoice breakdown and needs to know which column old reasoning belongs in.

The Claude API treats carried-over thinking according to where it came from:

- Thinking from earlier requests of the turn in progress, such as the reasoning before a catalog lookup, uses the context window and is billed as input.
- Thinking from earlier turns, on a model that keeps it (Claude Sonnet 5.6, for example), also uses the context window and is billed as input.
- Thinking from earlier turns, on a model that strips it (Claude Haiku 4.5, for example), takes no context window space and isn't billed.

None of these count toward `max_tokens`. Only the current request's thinking does, and it goes in the output column.